The `connectors:` field in the `legal-builder-hub` plugin's `allowlist.yaml` lists approved MCP server URLs and stays empty unless the user supplies a list. In restrictive mode, the mode that refuses unknown sources, an empty field has a real effect: any skill that declares a connector is refused. The `cold-start-interview` skill warns about this with the prompt, "Restrictive mode needs a connector allowlist — paste approved MCP server URLs, or I'll leave it empty and skills declaring any connector will be refused."